The zoom-rtms skill is a reference skill for Zoom Realtime Media Streams (RTMS), part of the partner-built Zoom plugin in the anthropics/knowledge-work-plugins GitHub repository. It gives developers who are new to RTMS a Quick Start Path of six steps, to be followed in order:

1. Run preflight checks first (`RUNBOOK.md`).
2. Understand the architecture.
3. Choose an approach, SDK or manual.
4. Understand the lifecycle.
5. Configure media types.
6. Troubleshoot issues.